**Q: What documents should I have ready before running the prior-auth-review-skill, and can I try it without any?**

The `prior-auth-review-skill` in anthropics/healthcare asks for PDF files. Four are required: the prior authorization request form (member info, requested service and provider details), clinical notes or H&P (history and physical examination), diagnostic imaging reports such as CT, MRI or X-ray, and laboratory results supporting medical necessity. Additional supporting documents, such as PFTs (pulmonary function tests) or specialist consults, are optional.

At the prompt you pick one of two options. Option (A) is to upload your own files by giving a path to each one. Option (B) loads a pre-configured sample case, a CT-guided lung biopsy, from `assets/sample/`, so a trial run needs no documents of your own.